Claude's Plugins page, the single page that took over from the separate Skills, Connectors, and Plugins tabs, is available on four plans. According to Anthropic's Claude changelog, those plans are Free, Pro, Max, and Ultra. Users on any of the four find their plugins, skills, and connectors on this one page.